**I assumed AI always has up-to-date information. How would I find out if it doesn't?**

Generative AI has knowledge cutoff dates, so its information is not always current. The "Testing the edges" exercise in Claude Academy's AI Fluency for K-12 Educators course offers a direct way to probe this. In a chat with Claude, ask something time-sensitive or local, for example this year's testing window or a standard that was recently revised. Then watch how the reply handles it. Does it add a caveat, or does it present stale information as if it were current? Choose a question whose correct answer you already know, so that you can recognize an outdated reply immediately.